# The life of a custom skill, from folder to task

Follow one skill, a set of release-checklist instructions, through Claude Managed Agents (beta, header `managed-agents-2026-04-01`).

**It starts as a directory.** An engineer writes `SKILL.md` and places any supporting files beside it. That directory is the whole skill.

**It enters the workspace.** The engineer uploads it, either zipped into one archive or as separate files. The destination is the Skills API's Create Skill operation, and the Files API plays no part. The response carries an ID of the form `skill_*`.

**It joins an agent.** Uploading is only the first of two steps. When the agent is created, its `skills` array (`Skills` in C# and Go) names the returned ID:

```json
{"type": "custom", "skill_id": "skill_01AbCdEfGhIjKlMnOpQrStUv", "version": "latest"}
```

In that array it may sit next to the other attachable type, Anthropic's pre-built skills for common document tasks.

**It gets used.** During a session, a task arrives that concerns a release. The agent draws on the skill automatically because it is relevant. Every skill works this way, whether it is custom, pre-built, or loaded from a repository.

**The path not taken.** The same instructions could have lived in a GitHub repository mounted on the session, which needs no upload and no entry in `skills`. That route requires a cloud sandbox, since self-hosted sandboxes do not support GitHub repository resources. It also makes the repository part of the agent's trust boundary, because anyone who can commit to it can add or change a skill.

On Amazon Bedrock the story differs, as agents there get skills from folders, without the Skills API or a GitHub repository.